**The $0 org-level spend limit after the Claude Enterprise seat migration**

A $0 org-level spend limit blocks all access in Claude Enterprise once Standard and Premium seats convert to Claude Enterprise seats. If an admin earlier set $0 as the limit on usage credits, that value persists through the migration, and users may be blocked immediately afterward. The limit is managed in Organization settings → Usage, which is the first place to check if users lose access unexpectedly.